**We get Claude through a vendor and are creating our own S3 bucket for Enterprise Frontier Safeguards. `user_profile_id` defaults to empty, so can we skip it?**

Not in your case. When the Enterprise Frontier Safeguards (EFS) bucket serves one customer of a company that offers Claude to its own customers, the Terraform variable `user_profile_id` must carry that customer's user profile ID on every apply. The ID begins with `uprof_`, and your vendor has it. Add this each time, unless your copy of the file already has the value written in:

```bash
-var "user_profile_id=<your user profile ID, which that company has>"
```

With the value set, the IAM roles accept only the calls Anthropic makes for you. Without it, they accept calls made for the entire organization named by `organization_id`, which can include the vendor's other customers. A vendor applying the file for a customer passes that customer's ID too.